Teams on the Claude Team or Enterprise plan that want to sell to business buyers, market to them, prepare quotes and serve them without switching out of Claude have a plugin meant for that work. It has reached general availability on those two plans and appears in the Claude marketplace under the name Salesforce in Claude.